**Q: `claude` is already on the PATH of our runner hosts. Can my wrapper just call that to decode the session token?**

Use the `CLAUDE_RUNNER_CLAUDE_BIN` environment variable instead. In a Claude Code self-hosted environment, which is in public beta on Team and Enterprise plans, wrapper scripts run inside the session before Claude starts. They receive the absolute path to the runner's own binary in that variable. Calling that path rather than a PATH-resolved `claude` ensures that the decode runs on the same binary the runner itself uses:

```bash
"$CLAUDE_RUNNER_CLAUDE_BIN" self-hosted-runner decode-token
```

The `decode-token` subcommand verifies the session token's signature and expiry, then prints its claims as JSON.